**Q: My understanding is that the Databricks Genie connector can handle follow-ups, so a second question doesn't have to start from nothing. Do I have that right, and how does it work?**

That's right. The Databricks Genie connector, which lets Claude send natural-language questions to Genie over MCP (the Model Context Protocol), supports follow-up questions through a conversation id. Passing the conversation id with a new question asks it in the same context as the earlier exchange. The connector's listing on the Claude marketplace words it this way: "Pass a conversation id to ask follow-ups in the same context." Questions are asked with `genie_ask` or `view_ask`, and responses come back through `genie_poll_response`.